**What does Claude do in a Slack channel that has no reply mode saved, and can I wipe a saved one later?**

Anthropic's Terraform documentation for `anthropic_beta_claude_tag_slack_workspace` covers both points under `reply_mode`, the setting for how Claude takes part in a channel. A null `reply_mode` on a channel means that the channel stores none yet. Claude then follows the reply mode chosen in Slack, if one was chosen, and otherwise uses `automatic`.

Wiping is not possible: a stored reply mode can be changed but never cleared. On a workspace, null has a different cause, since only channels store a reply mode and the value is always null there.